**`headersHelper` and MCP OAuth token refresh in Claude Code**

`headersHelper` is the configuration through which Claude Code 1.0.119 (September 19, 2025) added dynamic headers for MCP (Model Context Protocol) servers. It followed another MCP connection change from nine days earlier. In Claude Code 1.0.110 (September 10, 2025), MCP OAuth tokens began to refresh proactively, which meant they were renewed before their expiration.